The config loader for a game-testing bot rejects any setup where the per-request output limit is larger than the token allowance for the whole job. Its author assumed that one number must fit inside the other.

On the Claude Messages API that check is unnecessary, because the two values are independent. `max_tokens` is a hard cap on generated tokens for each individual request. `task_budget`, set in `output_config`, is an advisory cap across the full agentic loop, which may span many requests. It is a beta feature that needs the `task-budgets-2026-03-13` header and a supported model such as Claude Opus 5.6.

Neither value has to be at or below the other. A request with `max_tokens=128000` and `"task_budget": {"type": "tokens", "total": 64000}` is valid, and so is a budget larger than `max_tokens`. The author can delete the comparison and choose each number for its own scope.